Two review processes stay separate in the Model Context Protocol (MCP) project: one for SEP pull requests and one for conformance test code. They differ in maintainers and in CI. An author therefore does not need to bundle conformance tests into the pull request for a SEP, and the scenario goes to the conformance repository instead. Bundling was one of the alternatives weighed in SEP-2484 (created 2026-03-27), which turned it down because it would tie those independent processes together.